**What changes after the HIPAA configuration is applied to Claude Code and Cowork**

The HIPAA configuration, once applied by a Claude Enterprise organization's Primary Owner, puts Claude Code (local mode) and Cowork (local mode) under the Business Associate Agreement (BAA). Local mode is Claude Code in the terminal and the Code tab of Claude Desktop, and Cowork in Claude Desktop. Cloud features such as Claude Code cloud sessions, Claude Code Remote Control, and Cowork in the cloud aren't available afterward. The Primary Owner can't remove the configuration, which is currently offered only to organizations with an Anthropic account team.